# Worked example: a Claude Enterprise cap request solved by changing a role's default model

Pluto, an example company used in Claude Academy, runs Claude Enterprise with a mid-range model as its organization-wide default and reviews the analytics dashboard every month. In the second month, its Platform group reached its spend cap (the ceiling on how much that group can consume) and submitted a request for an increase.

**The review.** Pluto looked at the spend before approving anything. Most of it came from the most capable model doing routine work, namely pull-request summaries.

**The lever.** Claude Enterprise supports model access and effort caps per role, so a custom role can carry its own default model and effort cap that differ from the organization-wide default. An effort cap limits the effort level a role can use. Platform's members hold the Engineering role, and Pluto lowered the default model on that role. The spend cap stayed where it was.

**The result.** In the following month, Platform handled the same volume of work and finished under its cap.

**Repeating this in your own organization**

1. Open the analytics dashboard, which is where the regular spend review runs. It shows spend by model, top consumers and where usage is climbing.
2. Decide whether the extra spend is justified or is a symptom of a setting.
3. If a setting is the cause, go to your organization settings, where the default model and the effort caps live.
4. Check the effect at the next review. A new default model or effort cap applies from the moment you change it onward, and you can adjust it again as more data arrives.

When the review shows instead that the cap was set below what members actually need, re-base the cap, because a cap that is too low blocks real work.